`"limit": 5` is the setting in the MongoDB `$vectorSearch` stage that caps how many documents the search returns in the Claude Cookbook tutorial "How to build a RAG system using Claude and MongoDB" (March 6, 2024). `$vectorSearch` is the aggregation pipeline stage that matches the query's embedding against stored article embeddings. The tutorial's example query, "Give me the best tech stock to invest in and tell me why", shows the effect: exactly five articles appear in the printed list of retrieved sources. In Python, the stage reads:

```python
{
    "$vectorSearch": {
        "index": "vector_index",
        "queryVector": query_embedding,
        "path": "embedding",
        "numCandidates": 150,  # Number of candidate matches to consider
        "limit": 5,  # Return top 5 matches
    }
}
```